A contributor with a new, unproven pattern for the Model Context Protocol (MCP) does best to try it in an extension first. What MCP codifies are conventions that have shown their value and work across multiple implementations; it does not invent paradigms in the hope that adoption follows. The design principle describing this is "standardization over innovation."